**Which control to use when tidying conversations in the Claude app**

The Claude app lets you rename an individual conversation, delete an individual conversation, or delete a group of conversations in bulk. The right starting point depends on what you want to change and how many conversations are involved.

*The conversation is worth keeping but its name is unhelpful.* Rename it. Open that conversation, click the name shown at the top of the screen, and choose "Rename" when the options appear.

*One conversation is no longer needed.* Delete it from inside the conversation. After opening it, click its name at the top of the screen and pick "Delete".

*Several conversations need to go.* Use bulk deletion. Open Recents, the list of conversations, by hovering over the left side of the window and selecting "View all". Check the selection box of every conversation you want removed, then click the "Delete Selected" button.

As an example, someone with a useful recipe chat under a vague title and six abandoned drafts would combine two of these paths. The recipe chat gets a new title through its name at the top of the screen and "Rename", and the six drafts are checked in Recents and removed together with "Delete Selected".